**Canceling versus deleting a beta message batch in Go**

Canceling a message batch and deleting one are separate requests. Cancellation is a POST to /v1/messages/batches/{message_batch_id}/cancel, and it answers with the batch object. Deletion is a DELETE on /v1/messages/batches/{message_batch_id}, and it answers with a different type. In the beta namespace of Anthropic's Go SDK those types are `*anthropic.BetaMessageBatch` and `*anthropic.BetaDeletedMessageBatch`, returned by `Cancel` and `Delete` on `client.Beta.Messages.Batches`.

```go
client.Beta.Messages.Batches.Cancel(ctx context.Context, messageBatchID string, body anthropic.BetaMessageBatchCancelParams) (*anthropic.BetaMessageBatch, error)
client.Beta.Messages.Batches.Delete(ctx context.Context, messageBatchID string, body anthropic.BetaMessageBatchDeleteParams) (*anthropic.BetaDeletedMessageBatch, error)
```